**Not a Python shop. MCP dependency per language for wrapping a server as custom tools?**

For Claude Managed Agents (beta), wrapping an MCP server as custom tools needs an MCP SDK next to the Anthropic SDK. Outside Python, install it as follows:

| Language | Install |
| --- | --- |
| TypeScript | `npm install @modelcontextprotocol/sdk` |
| Go | `go get github.com/modelcontextprotocol/go-sdk` |
| C# | `dotnet add package ModelContextProtocol` |
| Java | `com.anthropic:anthropic-java-mcp` |
| PHP | `composer require mcp/sdk` |
| Ruby | `bundle add mcp faraday event_stream_parser` |
| Rust | `cargo add rmcp --features client,transport-streamable-http-client-reqwest` |

Serving the wrapped tools from the prebuilt self-hosted sandbox worker uses `EnvironmentWorker`, and only the Python, TypeScript, and Go SDKs have that.